**`/code-review --comment` on GitLab**

`/code-review --comment` was improved in Claude Code 2.1.257 to work with GitLab merge requests. It posts its review findings on the merge request by way of the `glab mr note` command. Before this release, the command reported a GitLab merge request as an unsupported target.

```
/code-review --comment
```